Amazon Bedrock is serverless. In practice, this means that people who use it do not have to manage any infrastructure. The point applies to anyone building generative AI applications on the service, including developers working with Anthropic's Claude models, which Amazon Bedrock offers together with foundation models from other leading AI companies as a fully managed service.